An approval rule or budget configured on an agent in Claude Managed Agents (beta) does not cover every Claude API call made from its sandbox, and neither do its tool settings. One class of call that escapes all three also follows a different organization's region, encryption and data retention settings. These are the calls that sandbox code makes with an API key or access token from a trusted organization, meaning one you added to the list of organizations whose credentials work in your sandboxes.